An aquarium's feeding controller has an `else` branch that dispenses food whenever the permission value isn't "deny". The developer worries about what an unrecognised value would do to a tank.

In Claude Managed Agents, a tool-use event arrives with an `evaluated_permission` field. Anthropic's Python reference loop (Python 3.11+; `anthropic` 2.19.0+, the first version with permission policies on custom tools) takes that field as the call's state until a confirmation or a result has been recorded in its `states` dictionary. It fails closed, so only an explicit `allow` runs a custom tool, which is a function executed by the client.

```python
def next_step(call):
    state = states.get(call.id, call.evaluated_permission)
    if state == "ask":
        return confirm
    if call.type != "agent.custom_tool_use" or state in ("deny", "closed"):
        return None
    if state == "allow":
        return run
    raise RuntimeError(f"Not running {call.id}: its permission is {state}")
```

`confirm` prompts a person and `run` executes the tool. Any other state on a custom call raises `RuntimeError`, and the feeder stays idle.